**Q: Our org-level @Claude profile grants more than I want in one channel. My plan is to bind a narrower identity profile to that channel so it takes those grants away. That should work, shouldn't it?**

It won't. @Claude identity profiles, the named and reusable bundles of policy that are bound to the organization, a workspace agent scope or a channel agent scope, only add capabilities. The `config-guide` skill of the `claude-tag-troubleshoot` plugin states that binding a profile to a channel agent scope cannot remove something an org-level profile already granted.

At session start, every profile bound to any scope in the resolution chain is applied additively, so the narrower channel profile is applied alongside the org-level one.